**Short version please: what are the ways a model can score well on my Claude eval without doing the task?**

Audit for three kinds of shortcut:

1. **Annotation artifacts.** These are surface patterns in the cases, such as question length, keywords or option order, that let a trivial baseline score well without solving anything.
2. **Label leakage.** Here the expected answer, or a near-paraphrase of it, appears somewhere the model can see.
3. **Answerability from memory.** The case is meant to test retrieval or tool use, but the model can answer from parametric memory, meaning knowledge it already holds from training. Cases about real, named entities are the ones to check.

In all three, a case can pass even though the work it was built to test never happened.